Before an investment proposal is drafted, the prospect has to be understood: who they and their household are, whether they use an advisor or invest on their own, and why the meeting happened. Also needed are estimated AUM (assets under management), account types, any holdings they share, their goals, and a risk tolerance given as conservative, moderate, aggressive or a questionnaire score. ESG preferences, concentrated stock and illiquidity needs count as constraints, and current fees and rival firms under consideration complete the list. Claude is told to collect all this in Step 1 of the investment-proposal skill in anthropics/financial-services, Anthropic's GitHub repository.